**Why is "Anyone at [your organization]" grayed out when I share my Claude design system? I built it.**

Creating the design system isn't enough, because that option is reserved for owners of your organization. The same applies to the Default design system option in Share. To roll it out to everyone, invite an organization owner from Share and give them Owner access to the design system. That owner then opens Share, sets the audience to Anyone at [your organization] and confirms. Afterward, the design system is in every teammate's + > Design system menu. Design systems in Claude are in beta on Pro, Max, Ultra, Team and Enterprise plans, and the Free plan doesn't have them.